Contact lookup in the `crm-autopilot` skill, part of Anthropic's small-business plugin, uses `Email` as its Salesforce search key, and Salesforce matches email addresses case-insensitively. When the match is ambiguous, the owner is shown `FirstName`, `LastName` and `Account.Name` to settle it. The contact's `Id` then becomes the `WhoId`, the field naming the person, on any activity logged against them.